**Getting one retry instead of two for a rejected thinking signature**

A gateway that rewords upstream errors hides a thinking signature rejection from Claude Code, which can then probe with two retries: the same body, followed by the body minus earlier thinking blocks. An operator can make the client go straight to one retry without those blocks by letting it recognize the rejection. Either the LLM gateway returns the upstream's error body untouched, or its rewritten message includes this token:

```text
capability_rejected: thinking_signature
```